`due date`, `source/target` and `rate[usd]` are the input fields of a translation agency's job-creation endpoint. They were copied from a web form, and a developer now plans to reuse them in a custom tool for a Claude Managed Agents (beta) agent. A custom tool is one that the agency's own code executes, for example a worker in a self-hosted sandbox.

None of the three fits. Inside a custom tool's `input_schema`, each property name must be 1–64 characters long and may contain only letters, digits, underscores, dots and hyphens. Spaces, slashes and brackets fall outside that set. These replacements are valid:

```json
{
  "type": "object",
  "properties": {
    "due_date": { "type": "string" },
    "language-pair": { "type": "string" },
    "rate.usd": { "type": "string" }
  },
  "required": ["due_date"]
}
```

The tool's own `name` follows a different rule: up to 128 characters, with no dots.